Its title states its audience: the "API primer for Claude ingestion" is meant to be ingested, or taken in as input, by Claude. In content it is a guide to the Claude API, and a concise one. Claude Platform publishes the primer at https://platform.claude.com/docs/en/claude_api_primer and lists it among the resources for AI ingestion.